A project tag whose value was set, changed, or removed inside a report's range splits the project across rows. In Claude Platform's Usage and Cost Analytics API (beta header `analytics-usage-cost-2026-08-24`), those rows keep the same project ID and differ in tag value. Every value that has usage or cost gets its own row. The split is expected behavior and not an error in the request.